**Q: So how did the story end in the single-agent-loop-kit as-tool run? Did they keep `diagnostics` as a tool or roll it back?**

They kept it, though not at the first opportunity. In the 2026-10-09 as-tool run of the support-desk example in anthropics/single-agent-loop-kit, the check-in after the `diagnostics` change did not settle on keep, fix or revert. It put forward four more reps of tasks t01 and t10 on both variants, 16 conversations in all, as the way to settle the question, and the person chose that option. `plan/PLAN.md` records those reps as asked for by the person. The person then kept the change. It stays on its branch, and the other three items on the worklist were not started.